Three U.S. jurisdictions is the most that one research run can cover when Westlaw Deep Research is used from Claude. A question comparing two or three states fits within that limit, while a comparison across four or more jurisdictions is not an intended use. The limit belongs to the CoCounsel Legal plugin, available to CoCounsel Legal subscribers.